**Getting two unused sandbox pods for a valid ping test**

Start two sessions of an agent that has no tools and send a message to each. That gives you running pods where no session has executed a command, which is what self-hosted Claude Managed Agents on Kubernetes needs for this test. Skip the step if two such pods already exist. Find their names and addresses, then ping the second from the first:

```bash
kubectl -n cma get pods -l anthropic.com/role=sandbox -o wide
kubectl -n cma exec <first-pod-name> -c worker -- ping -c 2 -W 2 <second-pod-address>
```

An unrelated error isn't a pass, so resolve it and try again. The ping check succeeds solely on `100% packet loss`.